**When an Entra admin should escalate a Claude login problem**

Some email mismatch problems call for help beyond Microsoft Entra ID settings. An out-of-seats error may appear while contracted seats remain free, or access may fail although the SCIM and SSO attributes look the same. An admin might also want to confirm what email Claude recorded for a person during SCIM provisioning, or have wrong-email ghost accounts and rogue free orgs removed. On Enterprise plans and SCIM-provisioned Console organizations, gather attribute mapping screenshots, the affected person's email, and the organization's domain, then contact Claude's Support team.